A solo developer named Ines plans her launch budget around new customers finding her recipe plugin through an Anthropic listing, and she is treating the spot as guaranteed and permanent. The Anthropic Software Directory Terms promise neither. Anthropic has no obligation to include submitted software in any of its Directories, meaning its directories, repositories, surfaces, and similar offerings. It may also remove software or its content, or refuse to display it, from some or all Directories at any time and for any reason, without liability to the submitter. The terms give examples: violations of the terms, user complaints, security concerns, and changes to Anthropic's Software Directory Policy. That list is not exhaustive. Ines's plugin could be declined at the start or taken down later, even when the trigger is a policy change and not something she did.